**Scope of custom-role connector permissions**

Custom-role connector permissions on Claude Enterprise plans govern the connectors an organization has added under Organization settings > Connectors. Two things fall outside their scope. They don't govern connectors that a member runs locally on their own machine, and they don't govern Claude Cowork when it is deployed on a third-party platform. For third-party Cowork deployments, use MDM instead.